Suppose you want `meta+k` rather than `Space` to record voice dictation in the Claude Code CLI. One mapping in `~/.claude/keybindings.json` is enough:

```json
{
  "bindings": [
    {
      "context": "Chat",
      "bindings": {
        "meta+k": "voice:pushToTalk"
      }
    }
  ]
}
```

After this edit `Space` is no longer the dictation key, even though the file never mentions it. You may add `"space": null` beside the mapping to make the intent obvious, but it changes nothing. The reason is that the bound action, `voice:pushToTalk`, uses only one key, so a custom key takes the place of the default.